**Our monorepo has Prettier and ESLint on the frontend and Ruff on the Python side. What will the automation recommender suggest?**

Expect three formatting and linting suggestions to be candidates. The claude-automation-recommender skill, from the claude-code-setup plugin for Claude Code, has a quick reference that pairs what it detects with a hook, meaning a command that runs automatically in response to a Claude Code event:

| Detected | Hook |
|---|---|
| Prettier config | Auto-format on Edit/Write |
| ESLint config | Auto-lint on Edit/Write |
| Ruff/Black config | Auto-format Python |

A Black config leads to the same Python recommendation as a Ruff config in that table. The plugin recommends only the top 1-2 automations per category, and the skill is read-only, so it suggests hooks without modifying files.